A project's coding guidelines and its `CLAUDE.md` file can shape the code reviews that a developer receives in Claude Code. One marketplace plugin draws both into its reviews automatically, alongside the context-aware analysis that it performs on the code itself. That plugin is CodeRabbit, the AI-powered code review plugin listed in the Claude marketplace, whose listing describes this behavior.